An organization using Claude for Work or the Anthropic API that wants to know how location is handled should read the Anthropic Privacy Center article titled "Does Claude use my team members' location?", which addresses commercial products. A person on Claude Free, Pro or Max needs the separate consumer article instead. Running Claude Code from a Free, Pro or Max account counts as consumer use, so it also falls under the consumer article.